**Moving a Messages API call from a public MCP server to a tunneled one**

Switching an existing Messages API request to a private Model Context Protocol (MCP) server reached through an MCP tunnel on Claude Platform (research preview) changes one field of the request format: the `url` inside the `mcp_servers` array. Everything else in the body, plus the `anthropic-beta` header, stays in MCP connector form. With the Python SDK the beta can be passed like this:

```python
betas=["mcp-client-2025-11-20"],
```

Don't confuse that value with `mcp-tunnels-2026-06-22`, a different beta that belongs to the Tunnels API.